`getAllPortals` and `getPortalDetails` are the two portal tools in the Zoho Projects plugin for Claude, a Claude marketplace plugin that controls Zoho Projects data through MCP (Model Context Protocol) tools. As the names indicate, the first retrieves all portals and the second retrieves a portal's details. Both are "get" tools. Portals have the smallest group among the plugin's 24 tools, and the plugin's tool list includes nothing for creating or updating a portal.